Teams may reach Claude through Microsoft Foundry, Claude Models on Google Cloud in its Google managed or Anthropic managed form, Claude Platform on AWS, Amazon Bedrock, Amazon Bedrock (bedrock-runtime) or the Claude API itself. All seven options carry the status stable for the pattern that collects batch results with the stop reason `refusal` and resubmits them to a different model, known as retrying refused batch requests.